Cache bypass, dynamic filtering and response inclusion are web search and web fetch capabilities that Azure-hosted Claude deployments in Microsoft Foundry do not offer. Such deployments accept just the basic tool versions, `web_search_20250305` for search and `web_fetch_20250910` for fetch. Later versions are available on deployments hosted on Anthropic, and requesting one from an Azure-hosted deployment returns `400 Bad Request`.